**My Claude Managed Agents agent printed an environment variable in its sandbox and got a placeholder instead of the API key I stored in a vault. Did I break something?**

That is the intended behavior. Vaults, where Claude Managed Agents keeps credentials, hold `environment_variable` credentials for non-MCP services such as CLIs, SDKs and direct API calls, in addition to credentials for MCP servers. These values are substituted at egress, meaning as the request leaves the sandbox. Code running inside the sandbox sees only the placeholder, while the outside service receives the real value.

The protection has one exception: if a service sends the secret back, the sandbox can see it. Vaults attach to a session through `vault_ids`.